`name`, on a Claude Managed Agents (beta) custom tool, follows four rules. It is unique within the agent. It has 1–128 characters made of letters, digits, underscores, and hyphens. It differs from every built-in agent tool, such as `bash` or `read`. It does not use the reserved prefix `mcp__` or `ant__`. The declaration below passes as long as no other tool on the agent is called `get_order_status`.

```json
{
  "type": "custom",
  "name": "get_order_status",
  "description": "Look up an order in the internal fulfillment system by order ID.",
  "input_schema": {
    "type": "object",
    "properties": {
      "order_id": { "type": "string", "description": "The order ID" }
    },
    "required": ["order_id"]
  }
}
```